`api_key_scope_missing` is the error code the beta Claude Tag API returns, with HTTP status 403, when the API key lacks the scope the request needs. Two scopes are involved: `read:claude_tag` for a read and `write:claude_tag` for a change. The details object, `BetaAPIKeyScopeMissingErrorDetails`, contains only the code.

```
BetaAPIKeyScopeMissingErrorDetails
  error_code: "api_key_scope_missing"
```